The `zoom-meeting-sdk-unreal` skill in the partner-built Zoom plugin for Claude sets a reading order under its "Start Here" heading. It opens with `unreal.md` and moves through the lifecycle workflow, the architecture, a join/start pattern example, high-level scenarios, an Unreal reference map, environment variables, and versioning and compatibility, with common troubleshooting issues last. The nine files are numbered as follows:

```text
1. unreal.md
2. concepts/lifecycle-workflow.md
3. concepts/architecture.md
4. examples/join-start-pattern.md
5. scenarios/high-level-scenarios.md
6. references/unreal-reference-map.md
7. references/environment-variables.md
8. references/versioning-and-compatibility.md
9. troubleshooting/common-issues.md
```